`MessageCreateParamsNonStreaming` and `Request` are the two Anthropic Python SDK types used to build requests for the Claude API's Message Batches API. The first holds the Messages API parameters for one request, and the second pairs those parameters with a `custom_id`. They live in different modules, so each one has its own import line.

```python
from anthropic.types.message_create_params import MessageCreateParamsNonStreaming
from anthropic.types.messages.batch_create_params import Request
```